Before wiring up a dog-grooming salon's appointment assistant, a new hire asks for the smallest working TypeScript sample in which Claude answers using something said earlier in the chat.

A multi-turn request to the Claude API needs only a history array and one call. The history is typed with the SDK's `Anthropic.MessageParam[]`, opens with a `user` message, and ends with the question to be answered:

```typescript
const messages: Anthropic.MessageParam[] = [
  { role: "user", content: "My name is Alice." },
  { role: "assistant", content: "Hello Alice! Nice to meet you." },
  { role: "user", content: "What's my name?" },
];

const response = await client.messages.create({
  model: "claude-opus-5-6",
  max_tokens: 16000,
  messages: messages,
});
```

Here `client` is created with `new Anthropic()` from `@anthropic-ai/sdk`. The name reaches `claude-opus-5-6` only because the first two turns travel in this request; the API is stateless, so unless a message thread is used, each call carries the full history.